The `document` content block carries a PDF to Claude, and its shape inside a Message Batches API request's `params` matches the one used in a regular Messages API call. Its `source` has `type` set to `base64`, `media_type` set to `application/pdf`, and `data` holding the encoded file. A `text` block with the question follows it. In this Python example, `pdf_data` is the base64 string.

```python
content = [
    {
        "type": "document",
        "source": {
            "type": "base64",
            "media_type": "application/pdf",
            "data": pdf_data,
        },
    },
    {"type": "text", "text": "Extract 5 key insights from this document."},
]
```